**Where to create, connect or delete a plugin marketplace**

Someone in a Claude Enterprise organization who needs a new plugin marketplace, wants to link one to a Git repository, or wants to remove one should open claude.ai. Those three operations are done there rather than by API call. A script written against the Claude API's Plugins API can read the marketplaces with List Plugin Marketplaces (`GET /v1/organizations/plugin_marketplaces`), but setting them up and tearing them down stays in claude.ai.